**Connector skill won't load in Claude Code. It has a zip of templates and a minified script. Related?**

Very likely, if the skill is one that Anthropic security-scans, such as a skill from a third-party Directory connector added on claude.ai. A scanned MCP skill (a skill served by an MCP server) doesn't load when it contains a `.zip` archive or a system file such as `.DS_Store`, so the zip alone is enough to stop yours.

The minified script is a second risk. A skill can fail the scan if it has minified code, compiled code, or an archive that the scan can't open, and a version that fails is blocked. Remove the `.zip` and any system files, and ship the script in readable, unminified form.